The diligence-issue-extraction skill belongs to the corporate-legal plugin in Anthropic's claude-for-legal repository on GitHub. It reads documents from a virtual data room (VDR), extracts issues according to the house diligence categories and materiality thresholds, and writes its findings in house memo format. Users run it as a slash command, and its argument is either a VDR folder path or a category name:

```
/diligence-issue-extraction [VDR folder path or category name]
```